Claude Sonnet 5.5 is strongest, according to Anthropic, in three kinds of work. The first is well-scoped everyday tasks, the second is fixing bugs, and the third is producing polished documents, slides, and spreadsheets. Anthropic gives this list in its changelog entry for the model, which is the second in the Claude 5.5 family and a faster, lower-cost complement to Claude Opus 5.5.